Sana from Workday, a plugin for using Sana in Claude, limits itself to the Workday information that each person is allowed to see, according to its Claude marketplace listing. The listing adds a second statement covering both what the plugin says and what it does: "The same permissions, approval chains, and business rules apply to every answer and action."